A developer at a ski-resort operator has queued a daily retry for three employees whose saved Claude instructions never arrive, and has asked each of them to type new ones. If those instructions are withheld, neither step will help. Claude's Compliance API user preferences endpoint (beta, Claude Enterprise only) withholds instructions for members who started fresh in a domain claim, missed its deadline, or began moving personal account data into an organization before September 1, 2026 (UTC). It treats those members as having no instructions, even after they save new text. By default, `GET /v1/compliance/organizations/{org_uuid}/user_preferences` leaves them out. With `include_unset=true`, it lists them with `null` for both `conversation_preferences` and `cowork_global_instructions`. The response gives no sign of whether a value is withheld or simply unset.